# Design note: what Claude Code removes with a plugin's final installation

A Claude Code plugin accumulates saved state: stored options, secrets, and a persistent data directory at `~/.claude/plugins/data/<id>/`. When `claude plugin uninstall` or the in-session `/plugin` panel removes the plugin's only remaining installation, the default is to delete all three.

## Exceptions

The data directory is left alone when the user asks for that, either with `--keep-data` or by selecting **Yes, uninstall and keep its data** at the `/plugin` question. It is also left when a second installed plugin uses the same folder, as happens when two IDs differ only in letter case.

A broader exception covers uncertainty. If Claude Code removes the plugin from the scope and then can't read the list of installed plugins back, the plugin may still be installed at another scope. Options, secrets and data directory all stay, and the uninstall still succeeds. The message says what stayed and how to delete it. With `--json`, the result includes `savedKept: "install_records_unreadable"` on Claude Code v2.1.282 or later.

## Signals

In these cases `--json` output shows `keptData: true`, and `/plugin` shows `· data preserved` if it asked about the data. When the user didn't choose to keep the data, both signals need Claude Code v2.1.281 or later.

## Extracted MCP bundle files

Files extracted from a plugin's MCP bundles live in `~/.claude/plugins/mcpb/`. Their deletion follows the options and secrets: when those are deleted, the files that v2.1.326 or later extracted are deleted with them. They are kept while another plugin uses an identical bundle. Whatever extracted files are still there get cleaned up automatically once no session has used them for the `cleanupPeriodDays` period.